Explore is a page in Claude, in beta, where coworkers browse shared artifacts, the docs, decks, designs and other work Claude builds on their own pages. It is available on the web and in the Claude desktop app. On Team and Enterprise plans, an artifact shared with everyone in the organization may appear there. The Share settings include a switch called Show on Explore. Turn it off and the artifact stays off the page, so coworkers will need its link to find it.